An electrician in Chile hears about a phone-camera tool built around a carpenter's know-how and asks whether it will ever cover his trade. Benjamin Torralbo, who built MaestrIA for the Built with Opus 4.7 Claude Code hackathon, wants it to. As of June 2026, his plan is that each trade will eventually have its own Maestro Mayor encoded inside, including carpenters, architects, plumbers, electricians and masons. He also wants MaestrIA to grow into new builds, hardware-store integration, formal budgets, contracts, reviews and a certification system. Benjamin says the software can help 280,000 more maestros like his father in Chile. His prize credits go toward developing the app, digitizing his father's company as a live pilot, and his own technical growth.